**Q: My Zoom Video SDK bot on Linux joins without an error, but `onSessionJoin` never prints anything. I keep the process alive with a sleep loop. What am I missing?**

The sleep loop is the problem. The "Session Join Pattern" example for Linux, part of the partner-built Zoom plugin in the anthropics/knowledge-work-plugins repository, warns that the Zoom Video SDK uses Qt/GLib internally to dispatch events. A loop like this one dispatches nothing:

```cpp
while (running) { sleep(); }
```

With it in place, callbacks such as `onSessionJoin` will never fire. A Linux bot must run a GLib main loop instead, which the example creates with `g_main_loop_new(NULL, FALSE)` and starts with `g_main_loop_run(g_loop)`.